On weekdays, Aisha is an IT administrator at a logistics firm that is an Anthropic customer. At home, she has a personal account of her own. While writing an internal explainer, she wonders whether Anthropic's published explanations address only individuals like her weekend self or also the arrangement with her employer.

Both cases are addressed. Anthropic distinguishes two situations in which it handles personal data: when the data comes directly from consumers, and when Anthropic acts as a processor for its customers, meaning it handles the data on a customer's behalf. Taken together, the Privacy Policy, the Data Processing Addendum, and the Help Center articles explain Anthropic's handling across the two. Aisha's explainer can name both situations and refer coworkers to all three resources.